**Our working group reached agreement on an MCP design question in Discord last night. The thread is there for anyone to read, so that counts as documented, yes?**

It doesn't, because Discord is not the Model Context Protocol (MCP) project's record. A Discord discussion heading toward a technical or governance decision must move to a GitHub Discussion, so the thread should have moved as the decision came into view.

Every technical or governance decision is written up in one of two places: a Discussion with the `notes` label, or the pull request of the relevant Specification Enhancement Proposal (SEP). That includes a Core Maintainer outcome on a SEP. In the modelcontextprotocol/modelcontextprotocol repository, only people with write access can open a discussion.